Cached content in a Claude API tool loop includes Claude's reasoning. Prompt caching stores a thinking block, the content block that holds that reasoning, together with the tool result that comes after it. In the messages below, the `thinking` block is cached with the `tool_result`. Changing the `thinking` setting during the turn makes cached messages miss.

```json
[
  {
    "role": "assistant",
    "content": [
      { "type": "thinking", "thinking": "", "signature": "EqMBCkYICxIM..." },
      {
        "type": "tool_use",
        "id": "toolu_01CswdEQBMshySk6Y9DFKrfq",
        "name": "get_weather",
        "input": { "location": "Paris" }
      }
    ]
  },
  {
    "role": "user",
    "content": [
      {
        "type": "tool_result",
        "tool_use_id": "toolu_01CswdEQBMshySk6Y9DFKrfq",
        "content": "20°C, sunny"
      }
    ]
  }
]
```